**A handoff message to the Owner who helps remove a Claude Enterprise MCP tunnel**

Hi Marcus,

I'm removing our MCP tunnel in Claude Enterprise, and the claude.ai parts need an Owner or Primary Owner, so I need you twice.

Before we start, please look at the tunnel's page under **Organization settings > Tunnels**. Tell me if you see a **Beta** badge or **Beta token**, or if there is no **Connect tokens** section. Any of those means it is a research preview tunnel, and we would read "Upgrading from research preview" before touching it.

Also tell me if you suspect the tunnel was compromised, because we would then respond to it as a compromised MCP tunnel instead of removing it this way. The same goes if you know of another cluster or host that should keep serving it. In that case we would remove just one cluster or host.

**First task, today.** Go to **Organization settings > Connectors** and remove every custom connector that points at the tunnel domain. Message me when you are done, and I will stop the tunnel stack on all installs.

**Second task, after I confirm the stack is stopped.** On the tunnel's page:

1. Under **Connect tokens**, open each token's three-dot menu and select **Revoke**. Do the same under **Setup tokens**. Archiving won't revoke them for us.
2. Open the three-dot menu at the top of the page and select **Archive**.

Please be sure of the tunnel before you click, since archiving is permanent and disconnects the tunnel's clusters and hosts. I will delete the stored credentials afterward.

Thanks,
Dana